## File uploads to a Claude connector tool

An upload moves a user's file from Claude to a tool on a remote MCP server, using the experimental MCP extension `io.modelcontextprotocol/files`, which is expected to have breaking changes. It takes four steps:

1. Claude calls the tool with the file's name, type, size, and digest.
2. The server responds with an upload target, which says where to send the file.
3. Anthropic's servers send the bytes to that target.
4. Claude repeats the call with the same arguments, and the server runs the tool.

Uploads require a connector added from the Connectors Directory and a server that serves MCP revision 2026-07-28.